**Do I even need a `case` for `BetaManagedAgentsUserCustomToolResultEvent`? I'm the one who sends results.** *C#, Claude Managed Agents beta.*

You need it, because the server produces results too, and its result for a custom tool call can reach the stream before the call event does. A loop without this case could execute a call that is already settled. Record every result's ID in a set, forget any pending approval for it, and check the set before handling a call:

```csharp
case BetaManagedAgentsAgentCustomToolUseEvent call when !closed.Contains(call.ID):
    // handle by permission
    break;
case BetaManagedAgentsUserCustomToolResultEvent result:
    approved.Remove(result.CustomToolUseID);
    closed.Add(result.CustomToolUseID);
    break;
```

`closed` is a `HashSet<string>` of answered call IDs. `approved` is the dictionary of calls you allowed that are still waiting for the server's echoed confirmation.